A freelance translator on Claude's Free plan wanted to put together a slide deck for a client pitch, and her brother, who runs operations at a logistics firm, was curious whether he could get live charts from his company's data. Both questions were settled by an Anthropic announcement dated October 8, 2026. On that day Anthropic took Claude Docs, Slides, and Design out of beta and made them available on every Claude plan, Free included, so the translator could build her deck without paying. Her brother's need fell under Claude Dashboards, which launched the same day in beta on paid plans only. A third product, Claude Motion, for animated explainers, also entered beta on October 8, 2026, but with narrower access: it was offered on Team and Enterprise plans.